An IT administrator at a design agency knows that several hundred people were invited to the agency's Anthropic organization, yet her script prints exactly 20 invitations every time it runs.

That number is the default page size of List Invites, the `GET /v1/organizations/invites` endpoint in the Claude API's beta organization API. Its `limit` query parameter sets how many invites come back per page. When `limit` is left out, it defaults to `20`; the allowed range is `1` to `1000`. She can ask for the largest page like this:

```bash
curl -G https://api.anthropic.com/v1/organizations/invites \
    -d 'limit=1000' \
    -H 'anthropic-version: 2026-10-21' \
    -H "Authorization: Bearer $ANTHROPIC_API_KEY"
```

Since `1000` is the ceiling, an organization with more invites than that still needs several requests. The response's `has_more` field indicates whether more results remain in the requested page direction.